`./scripts/test` runs the tests of the anthropics/anthropic-cli repository, where the `ant` Claude Platform CLI is developed:

```sh
$ ./scripts/test
```

Those tests run against a mock server that is set up from the OpenAPI spec. According to the repository's `CONTRIBUTING.md`, the test script manages that mock server for the contributor most of the time.